A language tutoring startup reaches Claude in two ways: its web product calls the Claude API directly, and a partner integration runs through Vertex AI. Building a cost history for investors, an engineer hears that Claude pricing changed in some way in autumn 2025 and needs to know which of the two paths to examine.

The change was global endpoint pricing, introduced on September 29, 2025. It applies to two cloud platforms, Amazon Bedrock and Vertex AI. Claude API pricing was unaffected. For the tutoring startup, only the partner integration on Vertex AI falls within the scope of global endpoint pricing, and the same would hold for any traffic sent through Amazon Bedrock. The web product's direct Claude API calls need no adjustment in the cost history on account of this change.